**Claude's write-ups in our report generator sometimes go on and on. Would a call cap or a timeout rein that in?**

Long replies call for a limit counted in tokens, and the Claude API gives you two kinds. `max_tokens` is the stop: the API enforces it on one response, and the model can't see it. A task budget is the signal: one allowance counted across the whole loop, which the model sees and can pace itself to, with nothing enforcing it. They work best as a pair. Keep `max_tokens` as a backstop, since with thinking on it covers thinking and tool calls as well as text, and a low value can end a request before any answer is written. A task budget that is too tight can make the model stop early or scale the task down.